**`CLAUDE_CODE_FULL_SIGN_IN_LINK`**

`CLAUDE_CODE_FULL_SIGN_IN_LINK=1` makes Claude Code print the full sign-in link. It was added in version 2.1.330, the same release that made the claude.ai sign-in link much shorter in `/login`, `claude auth login` and `claude setup-token`. The variable is meant for two cases: the short link shows an error, or a script reads values from the link.

```bash
CLAUDE_CODE_FULL_SIGN_IN_LINK=1 claude auth login
```